Replies to an invitation may not share a subject line. Some people just write "sounds great," and others answer in an old thread, so the messages may lack the original keywords. Finding them takes an understanding of context, which Claude applies when searching an inbox through the Gmail integration. Exact keyword matches are not required, but Claude still depends on the user giving clear direction about which messages are wanted.